The Modern Minimalist theme, part of the theme-factory skill in Anthropic's anthropics/skills GitHub repository, has a palette of four colors, each given as a hex code and assigned a role:

- **Charcoal** (`#36454f`) is the primary dark color.
- **Slate Gray** (`#708090`) is the medium gray used for accents.
- **Light Gray** (`#d3d3d3`) is for backgrounds and dividers.
- **White** (`#ffffff`) is for text and clean backgrounds.